**Procurement wants to buy Claude through Google Cloud. Do we lose Agent Skills?** *I believed Skills needed a direct account with Anthropic.*

You keep them on Claude Models on Google Cloud (Anthropic managed), where the feature is stable. Skills accept either Claude API credentials or credentials for a cloud platform that offers Skills. Four platforms carry stable status:

- Claude API
- Claude Platform on AWS
- Claude Models on Google Cloud (Anthropic managed)
- Microsoft Foundry

Foundry comes with two limits: Skills work only on Hosted on Anthropic deployments, and the skill version download endpoint is not supported there. Whichever credentials you end up with, each Skills request also needs the code execution tool in its `tools` array.